Sending traces from the Claude for Office add-in to an OpenTelemetry collector run by the admin takes a base HTTPS URL, to which the add-in itself adds `/v1/traces` before posting over OTLP/HTTP. The collector has to permit CORS from the add-in's origin. Headers such as a collector token are written as `key1=value1,key2=value2` in `otlp_headers`. The admin's bootstrap endpoint, which serves per-user config, delivers the base URL in `otlp_endpoint`.

```json
"otlp_headers": "Authorization=Bearer <collector-token>",
"otlp_endpoint": "https://otel-collector.your-domain.com"
```